**Same failed download, different outcomes**

A university's desktop team updates Claude across a library's computers while a web filter is interfering with downloads. Most machines keep working. A few that sat unused for a long time refuse to start any conversation.

The difference is which Claude CLI binary, the agent helper for Claude Desktop on third-party (3P), each device already holds. In Claude Desktop 19.28495.1 or later, conversations and tasks run on an earlier binary after a failed download only if it is Claude Code 2.1.308 or later. A successful download in Claude Desktop 3.1623.4 or later puts such a version on the device.

Machines with only an older version fail to start sessions as they would with none, showing messages such as **Couldn't download Claude Code**. The team needs to get the download from `downloads.claude.ai` working, and should keep the earlier version on the machines that still run.